An architectural photographer is working through a project with Claude, and the files involved are big. She needs to get them to an editor, but she worries that pushing heavy files through the chat will weigh the conversation down.

The WeTransfer plugin for Claude is meant for this case. According to its listing in the Claude marketplace, it lets users "Send large files without bloating the conversation". When she asks to share the files, the plugin uploads them to WeTransfer and returns a shareable download link, or WeTransfer emails the transfer if she adds recipients. Size is still subject to her account, since every transfer is created in her own WeTransfer account and follows her plan's limits and expiry.